Running out of memory during a MultiVI multiome analysis points to a large ATAC matrix; cutting the number of peaks and working with sparse matrices addresses it. Clusters that come out poorly point the other way, to too few features, and call for raising `n_top_genes` or the count of top peaks retained. This pair of causes and fixes is listed in the troubleshooting table of the MultiVI reference in the scvi-tools skill (bio-research plugin, anthropics/knowledge-work-plugins).